A cache miss right after restoring a fixed thinking budget on Claude Opus 4.6 or Claude Sonnet 4.6 is expected behavior in the Claude API. When a developer leaves adaptive thinking (`thinking.type` of `"adaptive"`) and returns to extended thinking (`"enabled"` with `budget_tokens`), the next request no longer matches what was cached. The reason is that the cached prompt includes the thinking settings. Migrating in the other direction has the same effect on its first request, so plan for a prompt cache miss whichever way the switch goes.